Twenty points each go to commands/workflows and architecture clarity, and fifteen each to non-obvious patterns, conciseness, currency and actionability, when a CLAUDE.md file is scored per criterion. Every file's entry also carries an overall score, a grade, a list of issues and recommended additions. Above those entries sits a short summary:

```
### Summary
- Files found: X
- Average score: X/100
- Files needing update: X
```

Together these parts make up the "CLAUDE.md Quality Report" that the claude-md-improver skill (CLAUDE.md Management plugin, anthropics/claude-plugins-official) has Claude produce.